For routine research work that comes around repeatedly, a scientist can step out of the workflow altogether and let an AI carry out all of it. The scientist's job then becomes oversight: observing how well the workflow performs, finding its weakest step and repairing that step. The AI Fluency for Scientists (beta) course on Claude Academy lists this among its five roles as "You running the system".